From fully connected to chat only: that is the range of access across which one Claude marketplace plugin is said to work, depending on how much or how little the user's company allows. Setup is guided. Both claims come from the marketplace listing for Unpaid Intern, the plugin described there as a free second brain for work.